A trademark prosecutor has just installed the IP Counsel plugin (`ip-legal`) from Anthropic's anthropics/claude-for-legal repository and skipped setup. He wants to see what a name screen looks like before spending time on configuration.

When the practice profile still contains `[PLACEHOLDER]` or `[Your Company Name]`, the `clearance` skill points out that the profile is unconfigured and offers two choices. The first is to run `/ip-legal:cold-start-interview`, described as taking 2 minutes, after which the screen is tailored to his practice. The second is to say "provisional." The skill then runs against generic defaults: US jurisdiction, middle risk appetite, lawyer role and no playbook. Every output carries this tag:

```
[PROVISIONAL — configure your profile for tailored output]
```

The provisional route suits his aim, since it lets him see what the skill does before committing to the interview.